The fields of `agent_with_overrides`, the per-session overrides object in Claude Managed Agents (beta), fall into two groups. The first identifies the base agent: `id`, plus an optional `version` that can be left out to use the agent's latest version. The second holds the settings to change, and any of `model`, `system`, `tools`, `mcp_servers` or `skills` may appear with the values the session should run with. SDK spellings differ: Ruby writes `system_`, Java and PHP write `mcpServers`, C# writes `McpServers`, and Go writes `MCPServers`.